**Q: Our seat tiers in Claude for Government allow only certain models. Does Ask Claude in the admin portal stick to those, and where do the questions get processed?**

Seat tiers don't govern it. Anthropic chooses the model that answers in Ask Claude, and the models that your seat tiers allow don't limit that choice.

As for location, each question goes to a model endpoint inside the Claude for Government FedRAMP High boundary. The request carries the question itself, the conversation so far, and whatever Claude reads from your deployment for that question.